A consultancy's chat bot posts a message whenever a colleague asks for a bigger Claude Enterprise allowance. The developer planned a second call per person to learn their present cap and how much of it is used.

That extra lookup is unnecessary. In the Spend Limits API, each pending increase request carries the requester's `actor.user_id` and a live `spend_summary` holding their current effective `amount` (the cap that applies to them) and `period_to_date_spend`. Those values are enough to decide. The Python SDK lists pending requests like this:

```python
client = anthropic.Anthropic()

increase_requests = client.beta.organization.spend_limits.increase_requests.list(
    status=["pending"], limit=100
)

for increase_request in increase_requests:
    print(f"{increase_request.id}: {increase_request.status}")
```

The method sits in the `client.beta` namespace. It requires an Enterprise Admin API key with the `read:spend_limits` scope and is available only to Claude Enterprise organizations.